**Should a big dataset be trimmed out of a Skill?**

Size alone is no reason to remove it. A large dataset, a full set of API docs or a long collection of examples can stay in an Agent Skill, the folder of instructions and files that Claude draws on, because tokens are spent only once Claude reads a file. Unread material simply remains on the filesystem. The corresponding authoring advice for Skills is to bundle comprehensive resources.